**Q: Reasons a trial could be stopped early, according to Anthropic's protocol skill?**

Protocol Section 10.2 in the clinical-trial-protocol skill (anthropics/life-sciences) lists six circumstances for early study termination:

1. The safety profile is unacceptable because the rate or severity of serious adverse events (SAEs) exceeds acceptable risk.
2. An interim analysis shows futility, meaning a low probability of achieving the study objectives.
3. New data from other studies make the study obsolete or unethical.
4. FDA or another regulatory body requests termination.
5. The sponsor decides to stop for business, financial or strategic reasons.
6. Enrollment is inadequate because enough participants cannot be enrolled within a reasonable timeframe.